**Picking GitHub repositories in a Claude Code self-hosted environment**

*Q: Our Owner enabled the GitHub connector, so I figured everyone could choose repos now. A few developers still can't pick their github.com repositories when starting a session. What did we miss?*

The connector is only one of two requirements. For developers to pick github.com repositories when they start sessions in a Claude Code self-hosted environment, both of these must be in place:

1. An Owner turns on the GitHub connector at https://claude.ai/admin-settings/connectors.
2. Each developer has their own GitHub connection.

Since your Owner has handled the first, check whether the affected developers have connected GitHub individually. Self-hosted environments, which run Claude Code cloud sessions on infrastructure your organization operates, are in public beta on Team and Enterprise plans.